**`anthropic.Client` in Google Colab**

`anthropic.Client` creates the Anthropic Python client, which gives access to the methods for handling messages and calling Claude models. The March 2024 Claude Cookbook tutorial on RAG with Claude and MongoDB builds it in Google Colab, passing an API key read from Colab secrets with `userdata.get`. The key is a Claude API key, found on the settings page of the official Anthropic website.

```python
from google.colab import userdata
import anthropic

client = anthropic.Client(api_key=userdata.get("ANTHROPIC_API_KEY"))
```